A research lab's platform administrator hears that Claude can't query the lab's Google Cloud project. The thread shows HTTP 502 `injection failed`, with no explanation of why, and she needs to know which log to open.

The lab connected a Google Cloud identity through Claude Tag's federated agent access, where Claude's identity token is presented to Google's token exchange. She checks these places:

* In Cloud Audit Logs, the Security Token Service API entry for the token exchange.
* The IAM Service Account Credentials API entry, if she named a service account.
* The Policy Denied audit log, if the lab uses VPC Service Controls.

She allows for log delivery delay before concluding there was no attempt. An empty result doesn't prove that nothing was sent, because Google can also refuse the exchange without logging it.